**`FATAL: HOST=… is not loopback, so ALLOWED_HOSTS is required`**

`FATAL: HOST=… is not loopback, so ALLOWED_HOSTS is required` is an error that stops the Claude Managed Agents TypeScript MCP server (anthropics/claude-quickstarts, `managed-agents/mcp-server-typescript`). It appears when `HOST=0.0.0.0` is set, which the Docker image does. `ALLOWED_HOSTS` lists the `Host` header values that the HTTP server accepts, and by default the server accepts the loopback names. The fix is to name the public hostname in `ALLOWED_HOSTS`.